**`CLAUDE_CODE_DISABLE_ADAPTIVE_THINKING`**

`CLAUDE_CODE_DISABLE_ADAPTIVE_THINKING=1` is a Claude Code workaround for Opus 4.6 and Sonnet 4.6 when the model build behind an LLM gateway rejects adaptive reasoning, the `thinking: {"type": "adaptive"}` body field. That rejection shows up as a `400` naming either the `thinking` field or the `adaptive` tag. The main remedy is upgrading the upstream, and the variable is an alternative that developers have on those two models.

```bash
export CLAUDE_CODE_DISABLE_ADAPTIVE_THINKING=1
```